**Q: Ending my messages with the assistant text "Summary: " gets a 400 on `claude-opus-4-5-20251101`. What am I doing wrong?**

A: The trailing space is the problem. That final `assistant` message is a prefill, text for Claude to continue. Claude 4.5 and earlier models accept prefills in the Messages API, but one that ends with whitespace returns a 400 error. Trim it:

```python
{"role": "assistant", "content": "Summary:"}
```

A second limit on the same models produces the same status code. If a request has a prefill and also sets `output_config.format`, the setting for structured outputs, the API returns a 400 error, so those two can't share a request. You don't have to guess which rule you broke, because the `message` in each 400 error states the cause.